Kenji is building a warehouse assistant on the Claude API and has given Claude an inventory lookup tool. When a user asks about stock levels, the response ends without the number, and his app displays an unfinished reply.

He should check the response's `stop_reason`. A value of `"tool_use"` means Claude has decided to use a tool and is requesting it. As a reference answer in the July 2024 Claude Cookbook guide to retrieval augmented generation (RAG) described the tool use workflow, the developer then takes three steps:

1. Extract the tool name and input from Claude's request.
2. Execute the tool code client-side.
3. Send the result back to Claude in a `tool_result` content block.

For Kenji, that means his own code runs the inventory lookup with the input Claude supplied and returns the stock figure to Claude as a `tool_result`.